**Asking for evidence with a fix in Claude Code**

Evidence with a fix means that when you ask Claude Code to fix a `/code-review` finding, you also ask for proof, such as test output. For a finding about a skipped test on a signup form, the request looks like this:

```
Fix the first finding: don't skip the empty-email test and restore the original assertion. Then run the tests and show me the output.
```

If a fix eventually grows into a large change of its own, run `/code-review` again.